**`New`, `Get`, `Update` and `List` on `client.Beta.Vaults` (Go)**

`client.Beta.Vaults` is the Anthropic Go SDK's beta service for vaults. `New` creates one with POST /v1/vaults. `Get` reads one with GET /v1/vaults/{vault_id}, and `Update` changes one with POST /v1/vaults/{vault_id}; both take a `vaultID`. Those three return `*anthropic.BetaManagedAgentsVault`. `List` calls GET /v1/vaults and returns `*pagination.PageCursor[anthropic.BetaManagedAgentsVault]`.

```go
// newParams:    anthropic.BetaVaultNewParams
// getParams:    anthropic.BetaVaultGetParams
// updateParams: anthropic.BetaVaultUpdateParams
// listParams:   anthropic.BetaVaultListParams
created, err := client.Beta.Vaults.New(ctx, newParams)
vault, err := client.Beta.Vaults.Get(ctx, vaultID, getParams)
updated, err := client.Beta.Vaults.Update(ctx, vaultID, updateParams)
page, err := client.Beta.Vaults.List(ctx, listParams)
```